A data analyst named Tomás has a Claude Code slash command that reads the files he names. He has only ever run it on one small file, and he wonders what happens with a typo in the path or a huge export.

The command-development skill in the plugin-dev plugin (anthropics/claude-plugins-official) gives a procedure for this in its testing-strategies reference, under Level 5, File Reference Testing. It runs the command on a single file, a missing file, two files at once, and a 100 MB file:

```bash
echo "Test content" > /tmp/test-file.txt
echo "Second file" > /tmp/test-file-2.txt

> /my-command /tmp/test-file.txt
> /my-command /tmp/nonexistent.txt
> /my-command /tmp/test-file.txt /tmp/test-file-2.txt

dd if=/dev/zero of=/tmp/large-file.bin bs=1M count=100
> /my-command /tmp/large-file.bin

rm /tmp/test-file*.txt /tmp/large-file.bin
```

Tomás looks for graceful error handling on the missing file and for both files being processed in the pair. With the large file, truncating or warning counts as reasonable behavior. The last line deletes the test files.